**"Bench sheet": an example Claude skill**

"Bench sheet" appears in Claude Academy's AI Fluency for Scientists (beta) course as a well-scoped skill, a skill being written instructions that Claude opens when a job matches. The instructions are:

```
From this protocol and my number of samples, give the volume of each reagent with 10% extra, and show the arithmetic.
```

Because the arithmetic is shown, the scientist can check each line of the result.